`created_at` and `expires_at` are timestamp fields of `BetaTunnelCertificate`, which describes a CA certificate attached to a tunnel in the Claude API's Tunnels API (research preview). `created_at` is an RFC 3339 datetime string giving the time the certificate was registered. `expires_at` gives the time the certificate expires in the same format, or is `null` if the certificate does not expire.